**OpenTelemetry streaming for Claude Cowork**

OpenTelemetry is the mechanism that Team and Enterprise owners use to stream Claude Cowork events to their SIEM (security information and event management) and observability tools. The stream shows security teams tool calls, file access, human approval decisions, and more. It has one stated limit: OpenTelemetry streaming is not a replacement for audit logging for compliance purposes.